**Naming rules for matter slugs in employment-legal, and what happens on a collision?**

Slugs, the short identifiers that name matter folders in the employment-legal plugin's matter-workspace skill (Anthropic's claude-for-legal repository), are lowercase with hyphens. Examples are `acme-msa-2026`, `zenith-renewal` and `vendor-xyz-nda`. When you run `/employment-legal:matter-workspace new <slug>`, the skill tells Claude to check two places, `matters/<slug>/` for current matters and `matters/_archived/<slug>/` for closed ones, and confirm the slug is in neither. If it has been used already, Claude is to ask you for a different one. The skill also covers the case where a slug is reused across archived and active matters: the archived one is preserved under `_archived/<slug>/`.